**Letter to a teammate starting on our Managed Agents service**

Welcome aboard. Here is the order of operations I wish someone had explained to me about Claude Managed Agents in the Anthropic Go SDK, where the calls are beta and sit under `client.Beta`.

Everything starts with an agent. You make one with `client.Beta.Agents.New(ctx, anthropic.BetaAgentNewParams{...})`, and it stores the name, the model, the system prompt and the tools. It is versioned and meant for reuse, so we create it during setup, keep its ID, and leave that call out of the request path. A session points at an agent, which is why the agent has to exist before `client.Beta.Sessions.New` runs.

A session joins that agent to an environment we created earlier. Ours also sets a title and enables async tools:

```go
session, err := client.Beta.Sessions.New(ctx, anthropic.BetaSessionNewParams{
    Agent:         anthropic.BetaSessionNewParamsAgentUnion{OfString: anthropic.String(agent.ID)},
    EnvironmentID: environment.ID,
    Title:         anthropic.String("Quickstart session"),
    AsyncTools: anthropic.BetaManagedAgentsSessionAsyncToolsParamsUnion{
        OfEnabled: &anthropic.BetaManagedAgentsSessionAsyncToolsEnabledParams{},
    },
})
if err != nil {
    panic(err)
}
fmt.Printf("Session ID: %s, status: %s\n", session.ID, session.Status)
```

Notice the pattern, which the agent call shares: the context goes in first, the new object and an `err` come out, and nothing touches an ID until `err` has been checked.

To look at a run, open `https://platform.claude.com/workspaces/default/agents/sessions/` followed by the session ID. Check which workspace your API key belongs to before you do. Only keys in the Default workspace use `default` in that path, and any other key needs its workspace ID there instead.